**What an `expectedName` move does at the next sync**

With `expectedName` set on the new `allowedPluginMarketplaces` entry, and every device on Claude Desktop 3.6556.1 or later, a plugin marketplace move in Claude Desktop on 3P takes effect at the next sync. Users' plugins stay installed. Each one runs whatever the new source lists under the same plugin name, so a plugin called `expense-policy` runs the new source's `expense-policy`. The `installationPreference` that applies is the one on the new entry.